Two models share the work in a museum's audio-guide backend: Claude Fable 5.2 drafts exhibit entries as JSON, and Claude Mythos Preview checks them. The engineer wants every reply to follow a fixed shape and isn't sure whether both models play by the same rules.

Structured outputs, the Claude Platform feature that makes Claude's output follow a JSON schema, covers both models, and both belong to the "earlier models" group. That group is Claude Mythos Preview plus every model whose version number is 5.5 or lower, including Claude Haiku 5.5 and Claude Fable 5.2. The number decides, so Fable 5.2 counts as earlier, and Mythos Preview is included by name.

Compared with later models, the group differs in four areas: responses, schema rules, complexity limits and schema caching. The engineer should design and test both schemas against the earlier-model behavior in each area.